**Q: Does an attestation remember what the control showed at the time? I figured it only stored my verdict.**

Sometimes it stores more than your verdict. For an automatic or information-only control on the Security posture page in claude.ai, the attestation's fields can include a copy of the control's current value, taken when the person attested. This happens in some cases only, so don't count on every attestation containing such a copy. When it exists, the copy sits among the fields together with the control, the attested value (Completed, Accepted risk, or Failed), the time of attesting, any end date, and the attesting account. Anthropic stores it under the same retention rules as those other fields.